A technical writer drafts the body of a plugin's security-review action and begins with a friendly note telling colleagues what the action will do for them. The file sits in `commands/`, so it is a legacy plugin command, and the create-cowork-plugin skill in Anthropic's knowledge-work-plugins repository has a rule against her opening: "Commands are instructions FOR Claude, not messages for the user. Write them as directives." The skill's example, where `@$1` includes the file named by the first argument, reads as orders:

```markdown
Review @$1 for security vulnerabilities including:

- SQL injection
- XSS attacks
- Authentication bypass
- Insecure data handling

Provide specific line numbers, severity ratings, and remediation suggestions.
```

A second rule covers paths. When her command points to another file shipped in the plugin, she uses `${CLAUDE_PLUGIN_ROOT}`, which stands for the plugin directory, so the reference stays portable.